On 2026-03-24, the first charter appeared for the Model Context Protocol (MCP) working group that deals with how servers proactively notify clients of state changes. That date is the earliest entry in the charter's changelog. The group did not yet carry the name Tasks and Events Working Group, which it received later. It was chartered as the Triggers and Events WG.